An integrator working for a small hotel chain, Ayesha, has a workflow that saves a pointer to the "Book now" button and reuses it later. After the site moves to the next page, the saved pointer no longer brings the button into view.

The cause lies in how element references work in the browser toolset of the Claude platform's beta Messages API. The `scroll_to` action's input, `BetaBrowserScrollToInput`, takes a `target` with `type: "ref"` and a `ref` string such as "ref_7". That string comes from an earlier `read_page` or `find` result:

```json
{"target": {"type": "ref", "ref": "ref_7"}}
```

Two limits apply. A reference is scoped to the tab that produced it, and it becomes stale after navigation or a major re-render. Ayesha's reference went stale when the page changed, so the workflow needs a new one from a fresh `read_page` or `find` result in that tab.